Someone reviewing a latency search on a Claude API workload, where many candidate changes were compared on an eval, needs to see for each one its name, what it affects, how it ended up, its seconds, quality and cost, and any remarks. Those five pieces of information are laid out one row per lever examined, under the header `Option | What it moves | Status | Result: seconds, quality, cost | Note`. The measured search calls this layout the options table.